Role assumption is Anthropic's route into your bucket under Enterprise Frontier Safeguards (EFS, in beta) customer-owned storage on AWS. You create the IAM roles, and Anthropic assumes them from its own AWS account, `804820989669`. Its work in Amazon S3 and AWS KMS is then carried out as those roles. The KMS key that encrypts the bucket is administered by your account, and the key's policy mentions neither Anthropic nor the roles.